BannerWise, Banner Health's enterprise AI platform powered by Claude Sonnet 4.5, had three primary applications among its users, according to Anthropic's case study. Document analysis and summarization was the largest at 32% of usage. Content creation followed at 20%, and development support with code optimization accounted for 16% of usage.